The pass-rate noise floor, the half-width of the paired-difference 95% confidence interval for an eval scored as pass or fail, has a quick approximation:

`1/sqrt(n·R)`

In this formula n counts cases and R counts reps (repeated runs per case). An eval of a Claude API application with 25 cases × 2 reps lands at about ±14 points. Growing the set to 100 cases × 2 reps brings it to about ±7 points.